`devexpress-reports-aspnetcore` is a skill in Dx Reporting, the Claude marketplace plugin for DevExpress XtraReports. It is for integrating the DevExpress Report Viewer and Report Designer into ASP.NET Core applications built with MVC or Razor Pages. According to the plugin's listing, the skill covers configuring `Program.cs` with `AddDevExpressControls` and `ConfigureReportingServices`, and it also covers registering client assets.